The Files API on Claude Platform retains a file until one of two events occurs: the file is explicitly deleted, or it reaches its configured expiration. Until then, the file remains in Anthropic's secure storage, where it is identified by its `file_id`. Deletion is one of the management operations that the Files API provides, alongside listing files and retrieving them.